The backend of a car-buying advisor picks which tools to offer Claude by scanning the shopper's newest message for keywords. When it resumes an answer that the API cut short, there is no new message to scan, so it sends no tools and sometimes gets a validation error.

The cut-short answer is a `pause_turn` response, which the Claude API might return when its server-side loop for server tools like web search runs long. A continuation of that turn has to include the same tools as the original request. The reason is that a paused turn can end with a `server_tool_use` block, the record of a server tool call, whose tool has not run yet. If that tool is missing from the continuation, the API returns a validation error.

The advisor should save the `tools` array with the paused turn and resend it unchanged.